A restart of Claude Desktop on third-party (3P) is enough when the operating system's secure storage wasn't available as the app launched, for example on Linux, where the app can start at login before the keyring does. The user restarts once secure storage is available and doesn't need to enter the API key again. If the app couldn't access the macOS keychain at launch, for example because the user dismissed the keychain prompt, the user restarts and enters their password or clicks **Allow** if macOS asks. Should the **Claude can’t read your saved key** banner stay, the user enters the key again.